To cover a company or product from several kinds of material, the research-agent demo in Anthropic's anthropics/claude-agent-sdk-demos repository has the agent use multiple researcher subagents, the agents that search the web. They are to look at the company website and official materials, news and press coverage, industry analyst reports, and user reviews and feedback. Financial information is included if it is public. This instruction is the "Research Approach" of the `/competitive-analysis` slash command.